**Q: Some of my older artifacts aren't in the artifact list from my Claude export. Why would they be skipped?**

Two kinds of artifacts are left off the list in a Claude data export. The first is any artifact that has been deleted. The second is legacy artifacts, meaning those made in a chat before September 16, 2026. If your missing ones date from before then, look at the chat where you created them, because a legacy artifact's text is usually in its chat.